Does a Python-only codebase need a JavaScript runtime before its Claude app can get an eval runner? With the Claude API skill it does not: the runner can be written in Python, or whatever language the project uses, as long as it follows the same output contract and keeps the scaffold's properties. Where a runtime is already on PATH, either one will do, since the skill's `runner-scaffold.mjs` and both report builders work under `node` or `bun`.